To find out how much each skill was used on a particular day, an organization can query the Claude API's organization analytics. The data comes back one skill at a time for the chosen day, split across pages by cursor-based pagination, in which a cursor marks the position to resume from. The endpoint that provides this is called Get Skill Usage, and it is reached with an HTTP GET on the path below:

```
/v1/organizations/analytics/skills
```